The Monta plugin for Claude, which operates EV charging infrastructure through the Monta API, does not work without credentials. It requires Monta API credentials made up of two values, a Client ID and a Client Secret, and both are created in Monta Hub. Once the plugin is installed, the user runs this command:

```
/monta:setup
```